**Q: Where does the discover-brand skill come from, and how do I run it?**

It belongs to Brand Voice, a plugin for Claude Cowork made by Tribe AI, which built it as a Cowork launch partner. The plugin's files are kept in the `partner-built/brand-voice` folder of the `anthropics/knowledge-work-plugins` repository on GitHub, and the skill itself is at `partner-built/brand-voice/skills/discover-brand/SKILL.md`. Brand discovery, the plugin feature that searches a company's connected platforms for brand materials such as style guides and pitch decks, is started with a slash command:

```
/brand-voice:discover-brand
```